**What rules does the algorithmic-art skill set for writing the philosophy document?**

Anthropic's `algorithmic-art` skill, in the `anthropics/skills` repository, lists three critical guidelines for the algorithmic philosophy, the `.md` text that describes an aesthetic movement before it is coded in p5.js.

The first is to avoid redundancy: each algorithmic aspect should be mentioned once, and concepts about noise theory, particle dynamics or mathematical principles should not be repeated unless they add new depth. The second is to emphasize craftsmanship repeatedly. The third is to leave creative space, which means being specific about the algorithmic direction while staying concise enough that "the next Claude" has room to make interpretive implementation choices at an extremely high level of craftsmanship.